A fixture-escaping grader is an eval grader whose verdict can be flipped by something outside the test fixture, such as host repo state, pre-seeded files or the wall clock. It measures the environment, not the agent. The `/claude-api hillclimb` workflow, which improves a Claude-powered app against a fixed eval, spot-checks the graders that its gates depend on before round 1. Each must be immune to those outside influences, and each must read the artifact that the agent actually writes.